Post-upload testing of a custom Claude skill starts with enabling the skill in your skills list. Next, try several different prompts that should trigger it, and review Claude's thinking to confirm that the skill is being loaded. If Claude isn't using the skill when you expect, iterate on the description, the metadata field in skill.md that states what the skill does and when to use it. Code execution must be enabled for skills, which come with Free, Pro, Max, Ultra, Team and Enterprise plans.